`memorySyncDeletions` in TypeScript (`memory_sync_deletions` in Python, `MemorySyncDeletions` in Go) is the first of two conditions for a local deletion to reach a memory store from a self-hosted Claude Managed Agents sandbox (beta). This `EnvironmentWorker` option has to be `"enabled"`, which is its default. The second condition is a later sync confirming that the file is still gone. Three events carry no deletions at all: an SDK worker's upload when the session goes idle, a graceful worker stop during a session, and a stopped work item. After those, the memory remains stored unless an earlier sync had already removed it.